**Team Chat Subscription and the scopes it adds**

Team Chat Subscription is the Zoom app setting where a chatbot's slash command and webhook endpoint are configured. The team-chat environment setup guide in the Zoom plugin (anthropics/knowledge-work-plugins repository) says that enabling it automatically adds three Chatbot API scopes to the app. `imchat:bot` covers basic chatbot functionality, `team_chat:read:list_user_channels:admin` lists channels, and `team_chat:read:list_members:admin` lists members. The Team Chat API scopes, by contrast, are added manually.